**How do the pre-round-1 checks relate to the full eval audit? Can I pick one?**

They aren't alternatives. In `/claude-api hillclimb`, the flow that improves a Claude-powered app by rerunning a fixed eval after each change, the full audit is a checklist covering the eval's cases, runner and grader. The checks that must pass before round 1 are a subset of it. They include showing that the eval can detect the win you want, confirming that the mechanism the score depends on is wired, recomputing the headline number from per-case results, and spot-checking grades on baseline failures. Each guards against a failure that has silently wrecked a run. Clearing them still leaves the rest of the audit to do.